**Getting a supplier comparison from Claude Desktop**

To get a table comparing delivery times across three suppliers, tell Claude in Claude Desktop: "Compare delivery times on these three suppliers' sites and put them in a table." Describing the web work is enough to begin, because a browser opens by itself next to the chat, and the completed result is delivered in the conversation. The browser that opens this way is Claude Desktop's built-in browser.